**Choosing the HTTP method for Zoom Video SDK session calls**

Similar-looking paths in the Zoom Video SDK API take different methods. This guide uses the methods listed in the Zoom plugin's endpoint inventory (anthropics/knowledge-work-plugins).

**If you are changing the status of the session itself,** use PUT: `PUT /videosdk/sessions/{sessionId}/status`.

**If you are recovering cloud recordings,** also use PUT on a `status` path. `PUT /videosdk/sessions/{sessionId}/recordings/status` brings back a session's recordings, while `PUT /videosdk/sessions/{sessionId}/recordings/{recordingId}/status` brings back just one.

**If you are changing livestream status,** switch to PATCH: `PATCH /videosdk/sessions/{sessionId}/livestream/status`. The parent path `/videosdk/sessions/{sessionId}/livestream` takes PATCH to update the live stream and GET to fetch its details.

**If you are changing the Realtime Media Streams (RTMS) app status,** use PATCH as well: `PATCH /videosdk/sessions/{sessionId}/rtms_app/status`, operation ID `updateSessionRtmsAppStatus`.

**If you are controlling in-session events,** send `PATCH /videosdk/sessions/{sessionId}/events`.

**If you want the session's SIP URI with passcode,** send POST even though the call retrieves something. The request is `POST /videosdk/sessions/{sessionId}/sip_dialing`, with operation ID `GetASessionSIPURIWithPasscode`.

**If you are listing, creating, reading or deleting sessions,** use GET to list and POST to create on `/videosdk/sessions`, then GET to read and DELETE to remove on `/videosdk/sessions/{sessionId}`.

Across the five `status` paths above, the session and recording ones take PUT, and the livestream and RTMS ones take PATCH.